Linked billing, the Anthropic beta in which customers connect a Claude Console organization to a platform's OAuth app and pay Anthropic directly, doesn't allow an app to be linked to the Console organization that owns it. To test the flow as a customer would experience it, the platform uses a second Claude Console organization. That second organization has to be one that can link, which means Anthropic bills it directly.